Mei is adding a question-answering feature to a library's website with the Claude API. She has rewritten her opening prompt six times before sending a single request, convinced she can spot the best wording by rereading it.

A prompt evaluation workflow, which scores Claude's responses to sample inputs, lets her stop polishing. Its first step asks only for an initial draft of the prompt she wants to improve, and a simple one is enough:

```python
prompt = f"""
Please answer the user's question:

{question}
"""
```

This draft becomes the baseline, the version against which later testing and improvement are measured. Mei cannot know whether it is effective until she evaluates it objectively, so her next move is to build a set of sample questions, run them through Claude, and have a grader score the results.